# Questions and Answers: When the CoCounsel Legal Deep Research Skill Declines

**When is the skill supposed to run at all?**
`cocounsel-legal:deep-research`, the skill for Westlaw Deep Research in the CoCounsel Legal plugin, is intended for users who specifically request legal research or Westlaw Deep Research, who ask for CoCounsel Legal support, or whose question requires explaining, analyzing, or synthesizing U.S. law. In those cases it is written to run the whole cycle of start, poll, and report autonomously.

**What is Claude told to do with a request that does not fit?**
The skill directs Claude to explain briefly that it isn't the right fit and to point to the suggested alternative. After suggesting one, Claude is not to attempt Deep Research any further for that task.

**A user asks for a contract template. Where does that go?**
It goes to CoCounsel, which the skill suggests for drafting legal documents, forms, or templates. CoCounsel is also its suggestion for commands to execute tasks.

**What about a question on a judge's record?**
Litigation Analytics on Westlaw is the suggestion. It covers analytics requests, for which the skill's example is "How often has Justice Scalia ruled in favor of…?", and it covers information about specific judges, attorneys, or parties.

**Does every excluded request come with an alternative product?**
No. Calculations, such as "What is the last possible filing date if…?", are marked as out of scope of Westlaw Deep Research, and outcome predictions are marked the same way. The skill names no other product for either category.